The authorization checkbox in the Claude Console's Create session dialog box confirms that you are authorized to use a vault. Select it if any vault remains under **Credential vaults** after you have removed those that the Claude Managed Agents session does not need. A vault holds credentials, such as one for an MCP server reached through an MCP tunnel (research preview on Claude Platform). Then click **Create session**; the Console saves the new agent and opens the session.